**I've had `Bash(NODE_ENV*)` in my allow rules for ages so Claude Code wouldn't bother me about those commands. Lately the Claude Desktop Code tab asks for approval anyway. Is my rule written wrong?**

Your rule ran into a change in Claude Desktop v5.11492.5, released on 2026-11-13. An allow rule lets matching shell commands run without an approval prompt, and that release made some shell allow rules that name a variable stop matching. `Bash(NODE_ENV*)` was the example given. Since the rule no longer matches, the commands that it used to cover ask for approval in Code sessions. The change applied to some rules of this kind, not to every shell allow rule, so look first at the ones that name a variable.